A county records digitization project wants to label each scanned easement agreement "cheap" or "expensive" before summarizing it with Claude Haiku 5.5. The developer's stopgap is file size in megabytes, which says little about how much text a file holds.

The threshold that matters is measured in tokens. Claude Haiku 5.5 bills prompts over 100,000 tokens at long-prompt prices ($0.50 USD per million input tokens and $2.50 USD per million output tokens), while prompts at or under that length cost $0.10 and $0.50.

Token counting on Claude Platform settles which prices apply to a document. Run it with the `claude-haiku-5-5` model, then compare the result with 100,000. A count above that number means long-prompt prices, and a count at or below it means the lower ones.